**Type match decides between an update and an irreversible delete**

Taking over a Bundle's hosts and path prefixes from an existing credential works one of two ways. Matching types allow an update that carries your secret, your settings and `null` in each unused optional field. Differing types require deleting the old credential, a step with no undo, and then sending your request again, which might meet a different error. Read the old credential beforehand, as its secret might be someone else's and can't be restored. This choice follows a `credential_already_exists` response (`409`) in the Claude Tag API, a beta for Claude Enterprise organizations.